# Release checklist: a Python price-comparison endpoint that uses web search

This checklist covers a Python service that sends Claude Opus 5.6 (`claude-opus-5-6`) a product name, lets it use the web search server tool, and asks for the result through JSON outputs. JSON outputs are the structured outputs feature, set with `output_config.format`, that makes Claude's response follow a JSON schema.

**1. The request goes through `client.messages.create()`.** The Python SDK's parse helper reads the first `text` block of the response, and the TypeScript helper does the same. When a server tool is part of the request, that block is not necessarily the answer, so the helper should not be used for this endpoint.

**2. The JSON comes from the last `text` block.** Blocks that arrive earlier can contain prose that Claude wrote around the search call, or even JSON. A block that parses cleanly is therefore no proof that it holds the final result. The code selects the block by type and position.

**3. The stop reason is read before any parsing.** A refusal can end a response early, and so can the token limit. The handler branches on the stop reason first and decodes the text only afterward.

**4. Length rules are tested in Python.** If the product summary must fit a 140-character display field, the service measures it after parsing. The Claude API does not enforce string lengths, and it leaves some nonstandard schema keywords unenforced as well.

**5. Strict tools get the same value checks.** Should the endpoint also define a tool with `strict: true` (strict tool use, which validates tool names and inputs against a schema), its inputs have the same gap. String lengths and those nonstandard keywords still need verification in the service's own code.